The Claude Max plan offers several ways forward when its usage limits are reached in Claude Code. Subscribers who consistently hit limits can consider upgrading to Ultra. Usage credits, once enabled, keep Claude running on Max after the five-hour session limit, the general weekly limit, or the separate weekly limit for Fable. For intensive coding sprints, a user can switch to a Claude Console account and purchase API usage credits. Waiting for the reset also works. Monthly API credits included with Max can't be used in Claude Code or for usage credits.